**What number goes in the request**

A developer at a weather-alert service has a stored event and wants cryptographic evidence that it sits in the append-only record, but is unsure which value identifies it.

The Access Transparency transparency log (in beta, for eligible customers) offers this through the Compliance API. `GET /v1/compliance/transparency_log/inclusion?leaf_index={index}` returns a Merkle inclusion proof, the set of hashes that ties one event to the log's signed root hash. The `leaf_index` parameter is a required integer of zero or greater, giving the event's position in the log. Its value is the `transparency_log_leaf_index` that the Activity Feed served on the event, so the developer copies it from the stored record. An optional string parameter, `organization_id`, is also accepted. Leaving `leaf_index` out, or sending something other than a non-negative integer, such as `-1` or `abc`, returns `400`.